When `curl` gets a response from `api.anthropic.com` but Claude Code keeps failing to connect, the problem usually sits between the runtime and the network rather than in the network itself. One candidate is software that intercepts outgoing connections. Container runtimes can do this, and Docker Desktop is one example. Closing such a runtime and retrying in Claude Code tells you whether it was responsible.